**Review comments: thinking settings in a Claude API chat agent**

A pull request for a streaming, tool-using agent described four changes. Thinking here means the work Claude does before answering, `display` is the setting for how much of it is shown, and effort sets the tokens spent on the whole response.

**Change 1: "Set `display` to `"omitted"` to lower the bill."**
Keep the setting if you like, but correct the rationale. The full thinking is billed under every `display` value, so this saves nothing. The real benefit is latency: since we stream, and no thinking text is sent before the answer, the answer can start earlier.

**Change 2: "Add `adaptive` to our list of effort levels."**
Please remove it. `adaptive` names a thinking type and is not an effort level. Effort does influence thinking, because its token spending covers how frequently and how deeply Claude thinks, but the two are separate concepts.

**Change 3: "Discard thinking blocks after each response to shrink stored history."**
This blocks the merge. The agent runs a tool loop, and within one the thinking blocks have to be stored and sent back. Returning them on ordinary turns is also recommended, as models that retain earlier blocks make use of the reasoning.

**Change 4: "Append 'think step by step' to the prompt."**
Leave it out for now, since thinking already covers it. Should testing show shallow answers, increase effort before anything else, and only afterward steer thinking through the prompt.